**Making a Slack channel inherit a setting again**

To undo a channel's or workspace's own value and return to inheritance, omitting the field isn't enough, because an omitted setting stays as it was. Send `null` to clear it:

```json
{"settings": {"guest_policy": null, "instructions": ""}}
```

Here the guest policy is cleared by `null`, and the instructions are cleared by being blank. Two cases treat `null` under separate rules: the reply mode and a restricted pool. All of this describes the `settings` object of the Claude Tag API, in beta for Claude Enterprise organizations only.